A 51% drop in generated code that needed multiple rounds of fixes is one of the headline results in an Anthropic customer case study, which says the change streamlined development workflows and made them more efficient. The company behind the figure is Lazy AI, whose platform lets users build web applications through prompts. It saw the result after integrating Claude 3.5 Sonnet for coding.